**A teammate told me that an Agent Skill for Claude is just a prompt string. What does one actually look like?**

An Agent Skill has more structure than a loose string. It is organized as a folder, and it uses a file named `SKILL.md` that follows a defined format. Creating a Skill therefore means laying out a folder and writing `SKILL.md` to match that format, so free-form text pasted into a file isn't the right starting point. The Agent Skills overview in the Claude Platform docs describes the folder structure, the `SKILL.md` format and the loading behavior. Read the first two before authoring one, and the third to understand how Skills get loaded.